By default, `sandbox.warmPoolSize` is two. This setting belongs to `cma-sandboxes`, Anthropic's Helm chart that runs one Claude Managed Agents (beta) sandbox per session on your Kubernetes cluster, and it gives the number of pods that the chart keeps ready for new sessions. Google Kubernetes Engine (GKE) is the exception: on GKE clusters the chart doesn't keep these ready pods.